`CLAUDE_CODE_DISABLE_VIRTUAL_SCROLL` is a Claude Code environment variable that affects fullscreen rendering. With a value of `1`, it switches virtual scrolling off, and Claude Code renders every message in the transcript. It is intended for one specific symptom: blank regions appearing where messages should be while you scroll in fullscreen mode. On macOS, Linux or WSL, export it before starting Claude Code:

```bash
export CLAUDE_CODE_DISABLE_VIRTUAL_SCROLL=1
claude
```